Each step in handling a message batch on Claude Platform on AWS has its own IAM permission. Submitting a batch with `POST /v1/messages/batches` needs `CreateBatchInference`. Reading `GET /v1/messages/batches/{id}` or fetching `GET /v1/messages/batches/{id}/results` needs `GetBatchInference`, and enumerating batches with `GET /v1/messages/batches` needs `ListBatchInferences`. A cancel request to `POST /v1/messages/batches/{id}/cancel` is covered by `CancelBatchInference`. Removing a batch with `DELETE /v1/messages/batches/{id}` is covered by `DeleteBatchInference`.